**Someone pasted me a screenshot of a graph supposedly made by Claude's code execution tool. Can I verify that, and with what?**

Not from a screenshot, because taking one drops the credential. On the Claude API, supported media files from the code execution sandbox carry a C2PA Content Credential, a signed manifest in the file's metadata, when downloaded through the Files API. Ask for that original download and inspect it with any C2PA-compatible tool; the open-source c2patool command-line utility is one option.

Be careful with a negative result. Screenshots, re-encoding, format conversion, and tools that strip metadata all remove the credential. A file with no credential may therefore still have been produced with Claude, and its absence settles nothing about where the graph came from.